Integrity checking is the purpose of the last delta in a thinking block when a Claude Messages API response with thinking is streamed. Earlier deltas, shaped `{"type": "thinking_delta", "thinking": "..."}`, fill in the block's `thinking` field with whatever text the thinking display setting allows. Right before the block closes with `content_block_stop`, the API sends the value that it uses to verify the block, in the shape `{"type": "signature_delta", "signature": "..."}`. A client assembling the block must recognize both `thinking_delta` and `signature_delta`.